The Primary Owner is the person an organization designates to oversee its Claude for Work plan, meaning a Team or Enterprise plan. This role manages each member's Work account, which is the account tied to the organization's plan, along with all the data associated with that account. A member using Claude through an employer's Team or Enterprise plan therefore has an account and data that the Primary Owner manages.